New members of a community gardening forum click the Claude login button, approve, and land on a long profile form. The developer planned to hold the code from the callback URL and redeem it once the form was submitted, however long that took.

Sign in with Claude (in beta) doesn't leave room for that wait. The `code` that `auth.claude.com` puts in the callback expires after 5 minutes, and it is single-use, so a second exchange of the same code isn't an option either. The back end first checks `state`, then `iss`, then the presence of `error`. If those checks pass and a `code` is there, it sends the code right away to the token endpoint, `https://auth.claude.com/v1/oauth/token`, in exchange for an ID token, the signed JWT that describes the user. The profile form can follow the exchange.